Messages typed by commuters get merged into one big instruction block by a transit-help bot, along with its rules and tone guide. The vendor sends that block to Claude on Amazon Bedrock as the system prompt. Now a city bus operator will host the storage for its own conversations.

The layout needs changing before that happens. Under Enterprise Frontier Safeguards (EFS), an end customer can hold their own S3 bucket and KMS key, and in that case the end customer reviews Safety Cases. The transcripts they receive leave out the platform's system prompt and tool definitions.

With the current design, the bus operator's reviewers wouldn't see what commuters wrote, since it sits in the omitted part. The vendor takes the users' content out of the system prompt and keeps only its own rules and tone guide there.